The stakeholder-summary skill in Anthropic's claude-for-legal repository (commercial-legal plugin) caps its contract summaries at under 200 words and asks for clauses to be quoted as full conditional sentences. When such a quote doesn't fit the length cap, the skill says to paraphrase rather than truncate. It counts "For promotional pricing, renewal resets to list" as a fair paraphrase. It rejects "renewal resets to list" because that wording promotes the exception to the rule.